URL sources let a Claude request refer to an image or a document by its address, and Amazon Bedrock's `bedrock-runtime` endpoint does not accept them for either kind of content. The Files API is the other input source that this endpoint does not support. Both limits apply to Claude requests made on `bedrock-runtime`, the endpoint for Bedrock's `InvokeModel` and `Converse` APIs, so neither route is available for supplying images or documents there.